# Decision guide: credentials and retirement in Claude Managed Agents

In Managed Agents, an agent is a stored configuration, a session is one run of it, and a vault is the resource that holds credentials.

**The agent calls an MCP server that needs auth. Where does the secret go?**
It goes in a vault. The agent's `mcp_servers` array has room for `{type, name, url}` only. Create the credential with `client.beta.vaults.credentials.create`, in the SDK's beta namespace, and pass the vault to the session in `vault_ids`. OAuth tokens need no refresh job of yours, since Anthropic auto-refreshes them from the stored refresh token.

**The agent runs a CLI, uses an SDK or calls an API directly. What then?**
Choose a vault credential of the `environment_variable` kind, which serves non-MCP services. Substitution happens at egress, so code in the sandbox holds a placeholder. The exception is a service that sends the secret back, which makes it visible there.

**Can a missing credential wait until the session needs it?**
Sort it out beforehand. A session lacking a credential, tool, data mount or context hits the gap mid-run, flails and gives up. Ahead of session creation, verify that each task action has a configured tool or MCP server, each MCP server has a vault credential, and each referenced file or host is mounted or reachable.

**Should a resource that looks unused be archived?**
Archive or delete only on an explicit request from the user. Archiving is permanent everywhere, with no unarchive, which rules it out as tidying for sessions or production resources.

| Archived resource | Effect |
|---|---|
| Agent, environment | Read-only; new sessions can't reference it |
| Session, vault, credential | Read-only |
| Memory store | Writes blocked; new sessions can't reference it |

Existing sessions keep running after an agent, environment or memory store is archived, but their writes no longer reach the archived memory store.